**Q: I want a "stop" button and a "change direction" box in my UI for a running Claude agent. What part of Managed Agents do I wire those to?**

Wire both to the session event stream. In Claude Managed Agents (beta), it is the mechanism for sending events to a session, streaming the session's responses, and interrupting or redirecting the session while it runs. The same stream can feed the progress view in your UI.

For a session working on an outcome, meaning a target result graded against a rubric, the two controls map to two events. A `user.message` event directs the agent's work as it progresses. A `user.interrupt` event pauses work on the current outcome and marks the `result` of the `span.outcome_evaluation_end` event as `interrupted`, after which you can start a new outcome.